Test the connection is the final step of the Claude Console's Connect workload wizard for Workload Identity Federation. The wizard creates the issuer, service account and federation rule, then listens for 15 minutes for a successful token exchange, in which the workload trades its identity provider's JWT for an Anthropic token. Triggering an exchange from the workload inside that window confirms that the setup works. If time runs out, the resources persist, and the federation rule's detail page lets you rerun the test.